While designing a wrapper library for colleagues who write only C#, a team lead has to decide what those colleagues subscribe to and where the methods that trigger the notifications should live.

The C++/CLI callback pattern in the UI Integration Guide for Zoom Video SDK Windows (Zoom plugin, anthropics/knowledge-work-plugins) splits the two. The managed wrapper exposes public .NET events for C# consumption. The methods that the native callback handler calls to raise those events go under `internal:`.

```cpp
public ref class ManagedWrapper {
public:
    // Managed events for C# consumption
    event EventHandler<EventArgs^>^ SomethingHappened;
    event EventHandler<DataEventArgs^>^ DataReceived;

internal:
    // Called by native callback handler
    void FireManagedEvent(int code, String^ message);
    void FireDataEvent(array<Byte>^ data);
};
```

In the guide's sample, the native handler's `onEvent` calls `FireManagedEvent` with an event code and message, and `onDataReceived` calls `FireDataEvent` with a managed byte array.